Which thinking mode should a developer pick for a previous-generation Sonnet with a 1M-token context window and 128K max output tokens? For Claude Sonnet 4.6, the model that this description fits, the recommendation is adaptive thinking, which it supports. The 1M figure is the context window, and the 128K figure caps the tokens that Claude Sonnet 4.6 can generate as output.